Three 400 errors in the Claude Messages API report a model without async tool support, each for a different place in the request:

* `does not support async tools`: the request's own model.
* `uses async tools, which that model does not support`: a model in the `fallbacks` list.
* `cannot be used as an advisor in a request that uses async tools`: the advisor tool's `model`.

They apply when the request uses async tools, meaning that it has the wait tool, a running result, or a late result.